A legal project manager is staffing a document review and hopes to budget lawyer hours only for the entries the agent marked as doubtful.

That budget would come up short for output from the `diligence-grid` template in Anthropic's anthropics/claude-for-legal repository. Its README states that the materiality filter and the column classifications apply heuristics, not legal judgment. A contract that the schema calls immaterial may be the one that kills the deal. A cell marked "answered" is still wrong if the extractor, the worker that pulls values out of documents, misread the clause.

The README therefore says reviewer time scales with `unclear` + `needs_review` + `answered` cells, not just the flagged ones. The manager should count cells in all three states when estimating hours, and should not assume that contracts labeled immaterial can be left unread.